**If I put the shopping agent from Anthropic's commerce-agents repo on Managed Agents, who runs what? And does my product catalog have to move to Anthropic?**

Your catalog stays with you. The `shopping-agent/managed-agents` directory in the commerce-agents GitHub repository deploys the shopping agent as an Anthropic-hosted agent on the Managed Agents API, which is in beta. The work divides three ways. The platform runs the agent loop and holds the session. The repository supplies the skills, the prompt and the tool contracts. Your commerce data sits behind an MCP server that you host yourself. Because the agent reaches that data through calls to your server, it sees what the server returns on each call and nothing else.